Polish and Vietnamese are on the roadmap for a nail-salon booking assistant, but its developer cannot find either language among Anthropic's published benchmark results and takes the absence to mean "unsupported."

Anthropic's multilingual table for Claude reports Global-MMLU scores for fifteen languages: English, Spanish, Portuguese (Brazil), Italian, French, Indonesian, German, Arabic, Chinese (Simplified), Korean, Japanese, Hindi, Bengali, Swahili and Yoruba. That list marks what was benchmarked in the table, not the limit of what Claude can do. Claude is capable in many languages beyond these fifteen, and it processes input and generates output in most world languages that use standard Unicode characters.

With no published figure for Polish or Vietnamese in that table, the developer should test with both: send realistic booking, rescheduling and cancellation messages through the Claude API and review the replies.